The `/matter-intake` skill in Anthropic's claude-for-legal repository (litigation-legal plugin) generates a slug from the matter name, using lowercase, hyphens and the year. It then writes under `~/.claude/plugins/config/claude-for-legal/litigation-legal/matters/`. The file `[slug]/matter.md` holds the full narrative intake, `[slug]/history.md` is seeded with the intake as its first entry, and a structured row is appended to `_log.yaml`. The skill tells Claude to confirm with the user: "Here's the row I'll write — any edits?"